A parcel-tracking agent on `claude-sonnet-5-6` usually survives failed clicks, but one night an exception escaped the loop and ended the job. The trace leads to the code that lists open tabs, which had raised an error after the browser crashed.

In the beta browser toolset of Anthropic's Python and TypeScript SDKs, that escape is a `ToolsetUsageError`. It stops the run, and Claude reads nothing. The tool runner and `tool_result` (TypeScript: `toolResult`) don't catch it, so it reaches their caller.

The SDK raises it in four situations:

- a configuration error
- a misuse of the SDK during a call
- a call after `close`
- any exception from the driver's state report, `_browser_state` (TypeScript: `browserState`), even a `ToolError`

The last case explains the crash. A `ToolError` from a member lets the run continue, but from the state report it doesn't. The developer handles `ToolsetUsageError` around the runner loop.